**Create Action URL (Claude API, beta user profiles)**

Create Action URL is a beta endpoint of the Claude API that belongs to the user profiles resource. It is called with the POST method, and its path contains the ID of a user profile:

```
POST /v1/user_profiles/{user_profile_id}/action_urls
```

The call creates a link, called an action URL. That link sends the end customer of the profile identified by `user_profile_id` to the Verification Portal.